**The `onAuthorized` listener in the Zoom plugin's In-Client OAuth example**

The `onAuthorized` listener is registered with `zoomSdk.addEventListener` before `zoomSdk.authorize()` is called, an order that a code comment stresses in the In-Client OAuth example of the partner-built Zoom plugin (Anthropic's `knowledge-work-plugins` repository). When the event fires, the listener takes `code` and `state` from it and posts them as JSON to the backend's token endpoint, `/api/auth/token`.

```javascript
// Set up authorization listener BEFORE calling authorize
zoomSdk.addEventListener('onAuthorized', async (event) => {
  const { code, state } = event;

  const response = await fetch('/api/auth/token', {
    method: 'POST',
    headers: { 'Content-Type': 'application/json' },
    body: JSON.stringify({ code, state })
  });
  // ...
});
```